Members of a community choir keep saying the rehearsal notices landed in their junk folders, and many messages come back undelivered. The volunteer who runs the website wants help with both problems. The Resend plugin in the Claude plugin marketplace includes a skill named `email-best-practices`, and its description lists emails going to spam and high bounce rates among the times to use it. Those are her two complaints. The same skill is meant for building email features, setting up SPF/DKIM/DMARC authentication, implementing email capture, and ensuring compliance with CAN-SPAM, GDPR and CASL. It belongs to the plugin's coverage of deliverability best practices. She gets it by visiting https://claude.com/marketplace/plugins/resend and choosing "Add to Claude", which brings the plugin's other four skills as well.